# How to point the Anthropic CLI at Amazon Bedrock

Version 2.15.0 of the Anthropic CLI (`ant`), released 2026-12-01, added support for Claude Managed Agents on Amazon Bedrock. These steps follow the behavior that release introduced.

**1. Choose a region.** Pass `--bedrock-region`, or set its environment variable. Requests then go to Amazon Bedrock in that region.

```sh
export ANTHROPIC_BEDROCK_REGION="<region>"
```

**2. Supply AWS credentials.** The CLI signs each request with the credentials that the AWS default credential chain finds. The exception is `AWS_BEARER_TOKEN_BEDROCK`: when that variable is set, its value is sent as a bearer token and requests aren't signed.

**3. Confirm that Bedrock is in use.** Several settings take precedence over the region: `ANTHROPIC_API_KEY`, an auth token, a profile named with `--profile`, federation, and Google Cloud, AWS and Foundry settings. This command shows which one is in use:

```sh
ant auth status
```

**4. Run your commands.** Every `ant beta:bedrock:*` command requires the region. With the region in use, `ant messages create` goes to Amazon Bedrock as well, so the setting affects more than the Bedrock-specific commands.

**5. Attach to a session.** The same release added `ant beta:bedrock:sessions connect`, which attaches to a session on Amazon Bedrock. It takes the same flags and shows the same views as `ant beta:sessions connect`.

**Optional: use a different URL.** To send requests somewhere else, pass `--bedrock-base-url` or set `ANTHROPIC_BEDROCK_BASE_URL`.